The Payhawk plugin for Claude accepts analytical questions about company spending from finance teams. Examples given in its Claude marketplace listing are spend by team, trends and anomalies. Such questions are asked in Claude, but they are answered server-side by Payhawk's insights engine. Payhawk is the spend management platform that the plugin brings into Claude.